**We use a model to grade our app's outputs, and I'd like to tune that grader. Does the Langfuse plugin for Claude Code have anything on this, or is it only about tracing and prompts?**

It goes beyond tracing and prompts. Among its key capabilities, the Langfuse plugin for Claude Code lists references on two evaluation topics: error analysis and LLM judge calibration. An LLM judge is a language model used to grade outputs, which is the setup described in the question. These two items are described as references, whereas instrumentation comes as a guided workflow and prompt migration as a skill. Evaluation is one of the three areas of Langfuse itself, an open-source LLM engineering platform that also handles tracing and prompt management.